# Design note: a session details panel built on the TypeScript Agent SDK

The panel has two lists: the subagents available in a session and its Model Context Protocol (MCP) servers. This note records how each list reads the SDK's types.

## Subagent list

Each row comes from an `AgentInfo` value, which describes an available subagent that the Agent tool can invoke. The title is `name`, the agent type identifier such as `"general-purpose"` or `"Explore"`. The subtitle is `description`, which explains when the agent should be used.

The model column has three cases, because `model` is optional and `'inherit'` has its own meaning:

```typescript
type AgentInfo = { name: string; description: string; model?: string };

function modelLabel(agent: AgentInfo): string {
  if (agent.model === undefined) return "Chosen by Claude Code";
  if (agent.model === "inherit") return "Same as parent";
  return agent.model; // an alias or a model ID
}
```

The `undefined` case gets a different label from `'inherit'` because Claude Code resolves it through the subagent model order.

## Server list

Each row comes from an `McpServerStatus` value. The panel shows an "in-process" badge only when `source` equals `sdk`, because only the application's own in-process server reports that value, whatever name another server is registered under. The `source` field needs Agent SDK v0.3.274 or later and shares its values with `source` on `McpServerProvenance`, the type that identifies the server behind an `mcp__*` tool. A row with an unrecognized `source` is handled like any other row that isn't `sdk`.

Neither `name` nor the `mcp__<server>__` tool-name prefix affects the badge. For every source other than `sdk`, `name` is untrusted text, so the panel escapes it before display.